# Design note: porting two tools from TypeScript to Python

A team has two Claude Agent SDK custom tools in TypeScript, a unit converter and a chart renderer, and wants Python versions. Three points need attention.

**The enum parameter.** The TypeScript converter restricts its category with Zod:

```typescript
unit_type: z.enum(["length", "temperature", "weight"]).describe("Category of unit")
```

Python's simple dict schema, which maps names to types, has no enum support. The port must hand `@tool` a full JSON Schema dict as its third argument:

```python
@tool(
    "convert_units",
    "Convert a value from one unit to another",
    {
        "type": "object",
        "properties": {
            "unit_type": {
                "type": "string",
                "enum": ["length", "temperature", "weight"],
                "description": "Category of unit",
            },
            "value": {"type": "number"},
        },
        "required": ["unit_type", "value"],
    },
)
```

**The chart result.** The TypeScript handler pairs an image with exact data through `structuredContent`, a JSON object kept apart from `content`. Here `chartPngBuffer` is a `Buffer` of rendered PNG bytes:

```typescript
return {
  content: [{ type: "image", data: chartPngBuffer.toString("base64"), mimeType: "image/png" }],
  structuredContent: { series: "temperature_2m", unit: "fahrenheit", points: [62.1, 63.4, 65.0, 64.2] }
};
```

A literal translation would lose the data points, since `@tool` doesn't forward that key. The Python handler keeps the image block and adds a text block holding the series, unit and points as JSON.

**The server wrapper.** TypeScript's `createSdkMcpServer` corresponds to `create_sdk_mcp_server` from the `claude_agent_sdk` package. It takes a name, a version and a list of functions decorated with `@tool`, and produces an in-process MCP server:

```python
from claude_agent_sdk import create_sdk_mcp_server

converter_server = create_sdk_mcp_server(
    name="converter", version="1.0.0", tools=[convert_units]
)
```